A founder's agent categorizes expenses for a touring theater company on a weekly schedule. He has rewritten its instructions to fix one mislabeled invoice and wants to know whether anything else broke. The regression check in Anthropic's launch-your-agent skill for Claude Managed Agents covers this.

After any agent update (v2, v3…), the skill re-runs the golden set, the real past cases with known-good results, against the new version and diffs the verdicts that the Outcome grader recorded. The comparison catches "fixed one case, broke another": a case that was `satisfied` before and now comes back `needs_revision` shows up in the diff.

His agent runs on a scheduled deployment, so the re-run has a particular place in the process. It is the pre-flight check that comes before changing the deployed agent version.